**Q: I shoot camera RAW and also have a pile of HEIC files. Am I right that converting those is the kind of request the Contenta Converter plugin for Claude is built to handle?**

Yes. The plugin's contenta-image-processing component, which works through the Contenta Converter command-line tool `contenta`, is meant to be used when a user asks to convert image formats. Its description in the Claude marketplace names camera RAW and HEIC explicitly, together with AVIF, JPEG XL, PSD and PDF. Those six are introduced with the word "including," so they are examples and not the complete set; the plugin's listing claims support for more than 100 image formats overall. The conversion runs locally, with Contenta Converter on your Windows PC.